Saving a workbook is not the end of the job when that workbook contains formulas: recalculation is mandatory, and a round of error checking follows it. The full sequence runs from picking a Python library (pandas for data work, openpyxl for formulas and formatting), through creating or loading the file, modifying it and writing it to disk, to running `python recalc.py output.xlsx` and then verifying and fixing errors. These six steps are the "Common Workflow" of the xlsx skill, which ships in the excel-demo of Anthropic's GitHub repository anthropics/claude-agent-sdk-demos.